# Design note: when changes take effect in Claude Desktop v5.11492.0

Several changes in the release of 2026-11-12 are about timing. All four here apply to third-party (3P) deployments, in which Claude Desktop uses the organization's own model provider.

**At the next configuration check.** A connector tool that device management sets to `blocked` stopped needing a restart. Open sessions refuse it once the app checks its configuration again, every 10 minutes by default. The scope is connectors that the app itself connects to.

**After a wait of up to 72 hours.** On macOS, an update restart could be held back by a locked keychain. When `autoUpdaterEnforcementHours` and `installedUpdateEnforcementHours` have no number set, the restart waits while the keychain is locked, for 72 hours at most. The purpose is that a saved provider API key still opens after the restart. An administrator who sets a number gets no keychain delay.

**According to the version that made the copy.** For `claudeAiImport.automatic3pImport`, what matters is which version copied a session. Most Cowork and Chat sessions copied by v5.11492.0 or later continue at the user's first message, without the "Continue this conversation?" prompt. Sessions copied by an earlier version keep asking, and so do Code sessions.

**On a fixed date.** Three settings were being retired: `coworkTabEnabled`, `chatTabEnabled` and `chatAdvancedFileAnalysisEnabled`. Version 5.11492.0 dropped the in-app deprecation warning about them, although versions 4.16336.0 through 5.1231.2 could still display it starting November 17, 2026. The absence of a warning did not mean that the settings would keep working. For version 4.16336.0 and later, the announced time for the app to stop reading them was 12:00 PM PT on December 17, 2026.